# Worked example: one-line activity log entries from tool outputs

Suppose an application built on the Claude Agent SDK for Python prints a line for each thing Claude does. Three formatters below each accept a tool's output dict.

**A `Monitor` watch.** Monitor runs a background event source. Its output has `taskId` (the background task's ID), `timeoutMs` (the effective deadline in milliseconds), `persistent`, and `keptInSandboxByCheck` (`bool | None`). No branch for endless watches is needed: `persistent` is False because all watches have deadlines.

```python
def log_monitor(out):
    return f"watch {out['taskId']} ends within {out['timeoutMs']} ms"
```

**An `Edit` result.** The optional `gitDiff` summary offers `filename`, `status` (`"modified"` or `"added"`), `additions`, `deletions`, `changes`, `patch`, and `repository`, the GitHub owner/repo when available. If it is missing, the formatter falls back to `structuredPatch`, the list of diff hunks, each made of `oldStart`, `oldLines`, `newStart`, `newLines` and a list of strings named `lines`.

```python
def log_edit(out):
    diff = out.get("gitDiff")
    if diff:
        return f"{diff['status']} {diff['filename']} +{diff['additions']} -{diff['deletions']}"
    return "; ".join(
        f"-{h['oldStart']},{h['oldLines']} +{h['newStart']},{h['newLines']}"
        for h in out["structuredPatch"]
    )
```

**A `Read` result of type `"image"`.** Here `file` contains `base64` data, a MIME `type` (`image/jpeg`, `image/png`, `image/gif` or `image/webp`) and `originalSize` in bytes. The optional `dimensions` object, meant for coordinate mapping, can hold `originalWidth`, `originalHeight` and the post-resize `displayWidth` and `displayHeight`.

```python
def log_image(out):
    f = out["file"]
    return f"{f['type']}, {f['originalSize']} bytes"
```

Given a PNG of 2048 bytes, the last function returns `image/png, 2048 bytes`.